**Q: Are there really two ways to get Claude Code cost per person? How do they differ?**

There are two. The first is the cost endpoint of the Usage and Cost Analytics API, which is in beta. Call it with these query parameters to limit results to Claude Code and group them by user:

```text
products[]=claude_code&group_by[]=actor
```

The second is the Claude Code Analytics API, which provides per-user estimated costs together with productivity metrics. Pick it when you want productivity data next to the spending, bearing in mind that its costs are estimates. Neither option is the legacy `/v1/organizations/cost_report` endpoint, which groups costs by workspace or description.